A missing tab is not an empty tab in the claude-for-manufacturing plugin's consolidated dataset, a workbook with one tab per entity. Any skill that finds an entity's tab absent carries on with the data that is present and states which entity is missing. For stock, the contract is more detailed, since absence must never be taken to mean nothing is on hand. Part locations are gathered by asking about each location, or from NetSuite, Infor M3 or an inventory export, and each answer stays marked unverified until confirmed. The skill bound by that `inventory` rule is `ncr-writeup`.